**Q: If I've put my own label on a Tres Finance transaction that the system already classified, my label wins, correct?**

A: Correct, according to the tres-erp-rule-suggestions skill in the TRES Finance plugin for Claude Code. The skill describes two sources of transaction tags. Classification activities, found at `tx.classification.activity`, are assigned by the system; INTERNAL TRANSFER and STAKING REWARDS are examples. Custom activity labels, found at `tx.customActivityLabel.labelValue`, are overrides assigned by users. For the rule engine's `tags` filters, the skill says the two sources are equivalent. Where a transaction carries both, the custom label overrides the classification.